**I'm fairly new to Anthropic's Compliance API. I already have the ID of one session that a colleague ran in a Claude app on her own computer. How do I fetch just that one instead of pulling a whole list?**

Send a GET request to the retrieve endpoint and put the ID in the path:

```
GET /v1/compliance/apps/sessions/local/{local_session_id}
```

Replace `{local_session_id}` with the ID that you have. This call retrieves one local session, which is the Compliance API's term for a session that a user ran on their own computer in a Claude app while signed in with their organization account. Your colleague's session fits that term if she was signed in with her organization account when she ran it. The path is the list path, `/v1/compliance/apps/sessions/local`, with the session ID added at the end.